Four activities around agents (build, observe, evaluate, optimize) make up the description of one destination for Claude OpenTelemetry traces, and that destination is Amazon CloudWatch Omni. A different phrase, active observability for agents, identifies Braintrust. Developers tracing Messages API requests, tool uses or Claude Managed Agents sessions can send request records to either partner over OTLP, which stands for OpenTelemetry Protocol.